**Q: How does the `claude-api` skill choose which of its docs Claude gets to see?**

It relies on progressive disclosure, meaning that only relevant documentation enters the context and the full set is not loaded up front. Three things drive the selection:

- **Language:** the language your project is written in.
- **Surface:** the Messages API or Claude Managed Agents (beta).
- **Task:** tool use, streaming, batches, and so on.

Suppose you are adding batch processing to a Go service on the Messages API. Claude loads the documentation relevant to Go, the Messages API, and batches, and leaves the rest out. The purpose of this design is to keep context efficient.